**`diagnostics` and `between_tools` in Anthropic Ruby SDK 1.74.0**

`diagnostics` on `Message` and `MessageCreateParams` is how the Anthropic Ruby SDK exposes cache diagnostics, which became generally available in version 1.74.0 on 2026-09-28. That version also added a thinking type called `between_tools`. A third change concerned Managed Agents, where the filter on the events list gained typed event type values.